# Decision Guide: Outbound Endpoints and Credentials for a Hosted Claude Agent SDK Agent

Self-hosting the Claude Agent SDK (TypeScript or Python) raises three questions about calls that leave the container.

**Which model endpoint must be reachable?**

| Where the model runs | Outbound HTTPS destination |
| - | - |
| Anthropic API | `api.anthropic.com` |
| Amazon Bedrock | The provider's regional endpoint |
| Google Cloud's Agent Platform | The provider's regional endpoint |

Add an entry for every MCP (Model Context Protocol) server and external tool the agent uses, since those endpoints need outbound access as well.

**How does the Anthropic API key reach the request?**

The SDK spawns a `claude` CLI subprocess, and that subprocess takes `ANTHROPIC_API_KEY` from its environment. There are two hosting options:

- *Secret manager.* Your secret manager supplies the value, and the key is present in the subprocess's environment.
- *Proxy.* You set `ANTHROPIC_BASE_URL` to a proxy's address. Model calls route through it, and it injects the key outside the container. Choose this option to keep the key out of the container.

**Where do tool credentials go?**

Here the guidance offers one answer: not in the agent's environment. Outbound tool calls go through a proxy that adds API keys after the request has left the container. For a research agent calling a search service, the agent sends the request without the key and the proxy supplies the credential on the way out.

The Anthropic key and the tool keys are thus treated differently. The first may live in the environment when a secret manager provides it, while tool keys should be injected only at the proxy.